**One script, two kinds of command**

A release engineer named Tomoko keeps a log script that should fire before Claude Code runs either a git command or an npm command. Her first attempt joined both patterns with `||` in a single filter, the way she would in a shell.

That filter is the `if` field of a Claude Code hook handler, the entry that names what runs when an event matches. It holds exactly one permission rule. No `&&`, `||`, or list syntax exists for combining rules. To cover several conditions, Tomoko defines a separate handler for each, both pointing at the same script:

```json
{
  "hooks": {
    "PreToolUse": [
      {
        "matcher": "Bash",
        "hooks": [
          { "type": "command", "if": "Bash(git *)", "command": "/path/to/log.sh" },
          { "type": "command", "if": "Bash(npm *)", "command": "/path/to/log.sh" }
        ]
      }
    ]
  }
}
```